**Avoiding surprise usage at launch**

Unexpected consumption builds up fastest when an entire organization receives Claude Code and Claude Cowork on the first day, since both use tokens at a significantly higher rate than standard chat. A staged rollout is the recommended alternative: the teams likeliest to be productive with these tools go first, and others follow in later waves. For Claude Enterprise admins, this makes surface access the initial control, ahead of any limits on tokens.